# Worked example: a policy message on a Max plan

Dana uses Claude Code on a Max plan. On Monday she sends a report with `/feedback`, and the feedback service refuses it:

```text
Couldn't send feedback: Feedback has not been enabled for your organization.
```

On Wednesday she types `/bug` on the same laptop. No feedback dialog opens. Claude Code instead tells her that the command is disabled by her organization's policy.

**Reading the message.** The text means that product feedback is turned off, and it has two possible origins: an organization policy that disallows product feedback from Claude Code, or an earlier refusal of a report by the feedback service. Monday's refusal accounts for what Dana sees. After a refusal, `/feedback` and `/bug` can answer this way for seven days, counted from the refusal and tied to the machine it happened on. The behavior covers every plan, Pro and Max included.

**What she does.** Dana waits until the following Monday, when the seven days have passed, and sends another report. That attempt shows whether the service still refuses her feedback.

**How older builds differed.** Before Claude Code v2.1.319, an earlier refusal did not produce the policy message, so Wednesday's reply would not have followed from Monday's event. The wording also changed. Before v2.1.302, the full message read:

```text
/feedback is disabled by your organization's policy. Contact your organization admin to enable it.
```